Anders is drawing a timeline of a multi-agent research run on Amazon Bedrock, with the main line of work on top and the helpers it started listed beneath in sequence. He had begun writing sorting code to put the records in that arrangement.

Claude's beta Managed Agents API on Amazon Bedrock already returns them that way. List Session Threads (`GET /anthropic/v1/sessions/{session_id}/threads`) responds with `data`, an array of `BetaManagedAgentsBedrockSessionThread` objects. The primary thread comes first, and the child threads follow in spawn order, which is the order in which they were started.

Anders can render the array as it arrives and delete his sort. If the session has enough threads to span several pages, he fetches each further page by passing the response's `next_page` cursor as the `page` query parameter.